Which user a claude.ai chat belongs to, which model it lists and when it changed can all be read without downloading a single message. Each chat entry gives an `id` (`claude_chat_...`), `name`, `href`, `model`, `organization_uuid`, `project_id` and `tags`, the timestamps `created_at`, `updated_at` and `deleted_at`, and a `user` object with `id` and `email_address`. These entries fill the `data` field, next to `has_more`, `first_id` and `last_id`, in the response of List chats, a Claude Enterprise Compliance API endpoint that leaves message content out.